Having run `ant auth login` does not guarantee that the `ant` CLI is using that login for the Claude API, because an environment variable can take its place. A developer who suspects that this is happening in the current shell can get a warning about the override from one command:

```bash
ant auth status
```